**`ref` in Validate Plugin Marketplace Repository**

`ref` is an optional body parameter of Validate Plugin Marketplace Repository, the Plugins API endpoint with which Claude Enterprise organizations check a GitHub marketplace for claude.ai. It names either a branch, whose tip is validated, or a commit by its full 40-character SHA. With `ref` omitted, the endpoint uses the branch that a synchronization would read, usually the repository's default branch. If that branch is not the default, the report's own `ref` field says which one was read.